Omni Analytics, a plugin in the Claude marketplace, makes a claim about consistency in its listing: "Every workflow you build in Claude draws on the same governed data, so analytics stays consistent across your organization." The stated cause is that all workflows share one body of governed data, and the stated result is that analytics remains consistent organization-wide.